**Planning to bump the top-level effort up when a user asks something hard, mid-thread, on the Claude Messages API. Safe for my cached prefix?**

Not reliably. Changing the top-level effort partway through a conversation can invalidate all or part of the prompt cache, because on the Messages API that setting shapes the rendered prompt.

One raw-API probe on a current top-tier Claude model showed the contrast. The full prefix was re-billed on 3 of 3 effort switches, and on none of 9 continuations that kept the same effort. Take those counts as a sign of what to expect and measure your own app.

A per-message form of effort keeps the cache, but only on the models and `thinking` settings that accept it. Whichever form you use, check `cache_read_input_tokens` after the change.